Hung streams, rate-limit errors, re-run cases and zeros of unknown cause can all undermine an eval of a Claude app, and discovering the gap mid-run is costly. A runner that already saves rows as cases finish and resumes idempotently can cover these risks cheaply if it plans ahead. The matching safeguards are, in order, a hard per-case wall-clock ceiling, jittered backoff on 429/overloaded with recorded retries, explicit case-retry semantics, and a failure class for each failed attempt.